A call to hold a key, hover, run JavaScript or press a key in the beta browser toolset of the Claude API is represented by a block with a common layout. Only `name` ("hold_key", "hover", "javascript_exec" or "key") and the type of `input` differ by action. The shared parts are `type: "tool_use"`, `toolset_name: "browser"`, an optional `caller`, and an `id` that matches `^[a-zA-Z0-9_-]+$`.

```json
{
  "type": "tool_use",
  "id": "call_2",
  "input": { "target": { "type": "ref", "ref": "ref_7" } },
  "name": "hover",
  "toolset_name": "browser"
}
```

The four block types are `BetaBrowserHoldKeyToolUseBlock`, `BetaBrowserHoverToolUseBlock`, `BetaBrowserJavaScriptExecToolUseBlock` and `BetaBrowserKeyToolUseBlock`.